An integration engineer at a marketing agency keeps being asked what values her search tool accepts and what shape its reply takes. She wants the tool's own description to settle both questions.

The sample `search_users` docstring in the Python MCP Server Implementation Guide, from the mcp-builder skill in Anthropic's anthropics/skills repository, shows how. Under Args it lists each validated input field with its type and, where they apply, example values, allowed range and default:

```
- limit (Optional[int]): Maximum results to return, between 1-100 (default: 20)
```

The `query` entry gives examples such as "john", "@example.com" and "team:marketing". Under Returns it writes out the full success-response JSON schema, with a type and comment for each field:

```
"total": int,           # Total number of matches found
```

It also gives the form of error responses: "Error: <error message>" or "No users found matching '<query>'". The guide requires this explicit type information in tool docstrings.